**Q: Quick sanity check on Enterprise Frontier Safeguards. With customer-owned storage on Google Cloud Storage, where does the data end up, and who on my team gets to open it?**

It ends up in your bucket, and nobody on your team gets to read it. Enterprise Frontier Safeguards (EFS), a Claude Platform feature in beta, offers customer-owned storage: a workspace's Sealed Safety Data is kept in a bucket that lives in your own cloud account. On Google Cloud, that is a Cloud Storage bucket that you create with Terraform in one of your projects.

Where the data sits and who can read it are separate matters. Your account owns the bucket, but your team can't read Sealed Safety Data, so leave any workflow that depends on reading those contents out of your plans.